**`agent_id`, `created_at_gte` and `created_at_lte` in `anthropic_beta_deployments`**

`agent_id`, `created_at_gte` and `created_at_lte` are optional String arguments of `anthropic_beta_deployments`, the data source in the Anthropic Terraform provider that lists Claude Managed Agents deployments. The first filters by agent ID. `created_at_gte` returns deployments created at or after the given time, and `created_at_lte` returns those created at or before it. Both time bounds are inclusive.

```hcl
data "anthropic_beta_deployments" "filtered" {
  agent_id       = var.agent_id
  created_at_gte = var.window_start
  created_at_lte = var.window_end
}
```